A developer designing an expense-report app is drawing the architecture for an agent that categorizes receipts. She is unsure which piece records how far a job has gotten and which piece makes the job move, and her first sketch assumes that creating a job is enough to run it.

Claude Managed Agents (beta) separates those roles. The session, an agent instance within an environment, acts as a state machine that tracks progress. It moves through statuses such as `running`, and it maintains conversation history across interactions. Events sent to the session drive the actual execution.

For her design, the session is what the app consults for a job's state, and events are how it hands over work. A receipt batch starts with a `user.message` event, sent in the Python SDK through `client.beta.sessions.events.send` or included at creation in `initial_events`. A session created without initial events does nothing until one is sent.